Every few months, a chess coaching site tears down and rebuilds parts of its Google Cloud project, service accounts included. The developer of its game-commentary service wonders whether a freshly created account that reuses an old address would inherit the old account's access to the Claude API.

With Workload Identity Federation (WIF), the protection is to make the federation rule match two claims from the Google identity token. `email` is the readable service account address. `sub` is the account's numeric unique ID, which Google never reuses. If someone deletes the account and later creates another with the same email, the pinned `sub` protects the rule.

```json
"claims": {
  "sub": "104892101234567890123",
  "email": "inference-worker@my-project.iam.gserviceaccount.com"
}
```

Set the full ID in `claims.sub`. Never use `subject_prefix` for Google tokens: a trailing `*` matches arbitrary service accounts across every Google Cloud project.